# Cost ledger: what clearing buys under each refusal

On the Security posture page in claude.ai, a member whose save is refused may be tempted to clear the attestation (the value saved on a control, with its comment). The return depends on which of two similar messages appeared. Wording and language can vary, so identify the message by timing as well as text.

| | Comment no longer shown for the organization | Comment couldn't be loaded |
| --- | --- | --- |
| How to recognize it | Appears only after **Attest** is clicked | Sits on the attestation and in the dialog box, and **Attest** cannot be clicked |
| Does clearing end it? | Yes | Possibly not; it can remain on every attestation |
| Comment | The hidden comment is deleted irreversibly | Any comment on the cleared attestation is deleted irreversibly |
| Attestation in effect | Ends | Ends |
| Attesting again on the control | Not always offered | Not always offered |

The costs match in both columns, while only the first column reliably removes the refusal. In the second column a member can lose the comment, the attestation and the option to attest again, and still face the message.

The confirmation for the second column adds a reminder: "Clearing also deletes any comment that couldn't be loaded." One case omits that sentence. It is an attestation with the value Accepted risk or Failed on an automatic control, carrying a note that it is not in effect because the control's check passes. Its confirmation is the same whichever message appeared, and it states that any saved comment will be deleted and that clearing cannot be undone. For an accepted risk there, the word is "reason."